**The 61,440-character cut in Claude Desktop on 3P telemetry**

At 61,440 characters, Claude Desktop on third-party (3P) stops exporting a captured value by default. The limit applies in the Claude and Code tabs, separately to each model response, piece of tool content, request body, and response body sent to your OpenTelemetry collector. User prompts aren't shortened. To tell whether a request or response body arrived incomplete, look at its body event: a shortened body is marked by `body_truncated` with the value `"true"`, and its original size, counted in characters, is recorded in `body_length`.